Someone mistypes the model name in the config of a Go news-digest bot, and the bot waits and resends for an hour. The week before, a traffic spike made the same bot give up at once. Its error handling has the two cases backwards.

With the Claude API Go SDK, the status on the unwrapped `*anthropic.Error` says which case applies. A 404 points to a bad model ID or resource; it can also mean the model isn't available to the organization, and it is not retryable. A 429 calls for backing off, meaning waiting before the next attempt, and then retrying.

```go
var apierr *anthropic.Error
if errors.As(err, &apierr) {
    switch apierr.StatusCode {
    case 404:
        // stop and check the model ID
    case 429:
        // back off and retry
    }
}
```

One exception applies to 429: when a monthly spend cap is the cause, the error is not retryable.